**I'm fairly new to Claude, so bear with me. If I want it to build me a spreadsheet instead of just answering a question, I have to switch into the right mode first, don't I?**

No, that step goes away once the unification of Claude Cowork and chat reaches your plan. According to Anthropic, you can put a quick question to Claude or give it a bigger task, such as a report, a spreadsheet, or a presentation, without picking a mode beforehand. Both kinds of request start from a conversation, because everything Cowork does is available from any of them. For your spreadsheet, you would describe what you need in a chat. Anthropic said the rollout would begin with Pro, Max, and Ultra plans, with Team and Free plans following.